**Code review flagged my harness for executing a Claude API agent's shell commands concurrently. What's the objection?**

The reviewer is pointing at a scheduling problem. Everything that runs through bash reaches the harness as an opaque command string with one shape for all actions. From that, the harness can't tell a `grep`, which is safe to run in parallel, from a `git push`, which is not. Since it can't separate the two, it must serialize bash actions and run them one after another. To get concurrency back, move the read-only work into dedicated tools like `glob` and `grep` and mark those as parallel-safe.